The bash tool (`bash_20250124`) of the Claude API has a typed declaration in four SDKs, and none of them takes an input schema. Java imports its class from `com.anthropic.models.messages`, and C# takes its class from `Anthropic.Models.Messages`.

Go:
```go
anthropic.ToolUnionParam{OfBashTool20250124: &anthropic.ToolBash20250124Param{}}
```

Java:
```java
.addTool(ToolBash20250124.builder().build())
```

C#:
```csharp
Tools = [new ToolBash20250124()]
```

PHP:
```php
tools: [new \Anthropic\Messages\ToolBash20250124()]
```